The goal "Cut cost per request" is what a developer gives `/claude-api hillclimb` to have it run its own search for Claude API savings. The command is an option once the project has an eval. It differs from the validation step inside `/claude-api cost-optimize`, the cost-optimization workflow, in what gets tested. That validation step measures the levers already on the report's ranked shortlist, whereas `/claude-api hillclimb` looks for improvements independently.